**Q: I tried one chart question on a fresh Claude Managed Agents agent and it cost more than Anthropic's Chartography figure. Did I misconfigure something?**

Probably you just started with a cold cache. Anthropic's per-chart costs for the Chartography chart-reading benchmark assume an agent in routine use: each chart's first request reads the agent's shared system prompt and tools from the prompt cache. That happens when another session of the same agent ran in the previous 5 minutes.

A chart run on its own costs about $0.03 USD more with Claude Opus 5 or Claude Opus 5.5, and about $0.12 USD more with Claude Fable 5.1. The figures also leave out sandbox time, which added under 1% in the August 2026 runs.